Arfiti Estonia is a plugin listed in the Claude plugin marketplace on claude.com. Its listing describes it as the Estonia country pack for the Arfiti ERP. The pack covers Estonian reporting work in four areas: the monthly VAT return, gross-to-net payroll, the annual report, and a guided build of a full year's books.